Because each lesson builds on key concepts taught in earlier ones, Anthropic advises taking its prompt evaluations course from the start. The course, which teaches how to write evaluations that measure prompt quality, has nine lessons and lives in the anthropics/courses repository on GitHub. The recommended entry point is lesson 1, titled "Evaluations 101".